Owen, a data engineer, pointed Claude Code at his company's proxy last week, and the admin confirms that his requests are arriving there. Today he hit the usage limit of his claude.ai plan, which surprised him because he believed the company account was covering everything.

The cause is his configuration. Owen set only `ANTHROPIC_BASE_URL` and supplied no gateway credential or company sign-in. In that case a saved claude.ai login stays the active credential. His requests do route through the gateway (the proxy between Claude Code and the model provider), but the subscription's usage limits and billing apply to them.

To have usage billed to the organization's provider account at API rates, Owen needs to connect with a gateway credential. His claude.ai subscription is then neither used nor charged.